Telling one kind of streaming event from another in the Claude API C# SDK is done with TryPick methods whose names leave off the `Message`/`Raw` prefix. Message-level events use `TryPickStart`, `TryPickDelta` and `TryPickStop`. Content block events use `TryPickContentBlockStart`, `TryPickContentBlockDelta` and `TryPickContentBlockStop`. All six belong to `RawMessageStreamEvent`, the item type that `client.Messages.CreateStreaming` yields.